**Identifying the guest in a Claude Meetings trust change**

When the Claude Meetings assistant is told to treat an external guest as a colleague, or to stop doing so, the compliance feed (`GET /v1/compliance/activities` in the Claude API) holds a `meeting_assistant_updated` record with `action` set to `guest_trusted` or `guest_trust_removed`. Matching that guest to the `meeting_trusted_guest_added` record is possible because both use the same tagged ID, in the field `trusted_guest_id`. Two limits apply. No other `action` value sets the field, and it is absent even on those two actions if the guest lacks a lasting ID, as a phone participant does.